**Q: Do Claude's OpenTelemetry spans use the standard GenAI attribute names or a proprietary set? And which version of the conventions should our schema target?**

They use both kinds of name. Span attributes from the Claude API and the Anthropic SDK follow the OpenTelemetry semantic conventions for generative AI (`gen_ai.*`) where a convention exists, as with `gen_ai.provider.name`. Anthropic's own attributes start with `anthropic.`, as with `anthropic.workspace.id` and `anthropic.request.id`.

The spans follow the conventions at commit `e57c543b` of September 24, 2026, in the `open-telemetry/semantic-conventions-genai` repository on GitHub. The conventions are still in development, so check your schema against that commit.